When an in-house team plans international hiring with the employment-legal plugin from Anthropic's claude-for-legal repository on GitHub, it works through `/expansion-kickoff` and `/expansion-update`. Both commands draw on a shared reference framework for implementation planning, which they load themselves. That framework is the skill named `international-expansion`. Because its frontmatter sets `user-invocable: false`, a user never calls it directly and reaches it only by way of those two commands.